After a product dispute settles, a company's head of litigation wants to know what it really cost and whether the early estimate was any good. The settlement figure alone seems too narrow to her.

The matter-close skill in the litigation-legal plugin of Anthropic's claude-for-legal repository captures final exposure in three parts. First is the actual cost to the company: the settlement amount plus fees plus any injunctive or structural cost. Second is a comparison against the initial exposure range recorded at intake, which the skill frames as "did we call it?" Third, and only if the matter was reserved, is reserve accuracy, meaning the amount booked against the actual amount.

She runs `/matter-close` with the matter's slug, its short identifier, and these figures become part of the closing record.